**A misspelled tool name leaves a Claude Code deny rule without effect on the intended tool**

If you mistype the tool name in a deny or ask permission rule, Claude Code won't recognize the name, and the tool you intended isn't covered by the rule. Writing `Bsh` when you meant Bash is an example, and changing it to `Bash` resolves the problem. Interactive sessions on v2.1.305 or later point out the mistake with a row under the startup banner, which for this example reads `⚠ Deny rule Bsh matches no tool · check for typos`.